A freelance developer is writing the JSON for a client's approval bot by hand. He would like to see how the header, columns and buttons will look together, and he would rather not type every nested bracket himself.

The tool for this is the Team Chat App Card Builder at https://appssdk.zoom.us/cardbuilder/. It is the one that the Zoom plugin's message card reference names for testing Zoom Team Chat chatbot cards, the structured messages made of an optional `head` and a `body` array of components. The Zoom plugin is a partner-built Claude plugin in the anthropics/knowledge-work-plugins repository.

The reference lists three uses for the Card Builder: previewing card designs, testing layouts and generating JSON. The developer can preview the approval card there, test how its components are arranged, and have the tool generate the JSON.